A learner looking for an introduction to prompt evaluation, followed by human grading, code grading and classification, will find those topics in that order in four consecutive lessons from Anthropic. The introduction is "Evaluations 101", human grading is covered in "Writing human-graded evals with Anthropic's Workbench", code grading in "Writing simple code-graded evals", and classification in "Writing a classification eval". They are numbered 1 through 4 in the nine-lesson prompt evaluations course in the anthropics/courses repository on GitHub.